While tracing a currency-conversion agent, a developer tries to work out what has been stored after the second call. The agent uses thinking and an exchange-rate tool on the Claude Messages API, with a prompt caching breakpoint (`cache=True` in this sketch) on the tool result:

```text
Request 2:
User: ["How many euros is 200 dollars?"],
Assistant: [thinking_block_1] + [tool_use block 1],
User: [tool_result_1, cache=True]
Response: [thinking_block_2] + [text block 2]
```

A request caches its request content, not the response. After this call, the cache includes the user message, `thinking_block_1`, `tool_use block 1` and `tool_result_1`. The newly generated `thinking_block_2` and `text block 2` are not in it, because they belong to the response. They become request content only when the agent sends them back as an assistant turn in a later call.